**Q: I'm new here. I want a mockup and maybe a one-page visual to pass around to colleagues. Which part of Claude does that?**

That's Claude Design. It produces visuals, mockups, prototypes, and one-pagers that you can share with others, and you can ask for one in a unified Claude conversation, where chat and Claude Cowork are combined. For instance, ask "Make a one-page visual summary of this launch plan," and Claude lays the plan out on a single page for you to review before sharing.

You can edit the result yourself or tell Claude what to change, then share it by link or export it. Unified Claude comes with Pro, Max, and Ultra plans, and with Team and Enterprise plans that have **Chat and Cowork unified** turned on.